Four keys in Claude Code managed settings govern the origin of skills, agents, and plugins: `strictKnownMarketplaces`, `disableSideloadFlags`, `strictPluginOnlyCustomization`, and `syncClaudeAiPlugins`. Managed settings are the policy a platform or IT admin owns, which individual engineers cannot switch off. Each key handles a different route. The first is an allowlist of plugin marketplaces, the second rejects single-run sideload flags, the third blocks skills and agents stored in home directories or repos, and the fourth, when `false`, turns off plugins synced from a claude.ai account.

```json
{
  "disableSideloadFlags": true,
  "strictPluginOnlyCustomization": ["skills", "agents"],
  "strictKnownMarketplaces": [
    { "source": "github", "repo": "example-corp/approved-plugins" }
  ],
  "syncClaudeAiPlugins": false
}
```